**GitOps shop here. At what point is it safe to re-enable sync after rolling out `cma-egress` for self-hosted Claude Managed Agents on Kubernetes?**

Wait for two conditions: everything is running again, and the tool's source matches what you deployed. Turn automated sync off in Argo CD or a similar tool before you begin installing the egress gateway (`cma-egress`, the sandboxes' proxy to the internet). Left on, it can undo your changes and restart what you stop.

With sync off, begin by building and pushing the gateway's image from the top directory of the installed release's archive. Use the `REGISTRY`, `TAG`, and `PLATFORM` variables from your Kubernetes deployment:

```bash
docker buildx build --platform "$PLATFORM" -f kubernetes/egress/Dockerfile -t "$REGISTRY/cma-egress:$TAG" --push .
```